**Changing a memory store's name, description or metadata**

To rename an existing container of agent memories, reword its description or adjust its metadata on the Claude API, send a POST request to `/v1/memory_stores/{memory_store_id}` with the store's ID in the path. The three editable properties map to the optional body parameters `name`, `description` and `metadata`, and one request can set any combination of them. This operation is the beta endpoint named Update a Memory Store.

```json
{"name": "team-memory", "description": "Shared project notes", "metadata": {"team": "search"}}
```